**We have forty repositories on GitHub and just one of them calls Claude. What stops the other thirty-nine from using our federation setup?**

The `subject_prefix` in your federation rule does, provided it includes the repository name. Workload Identity Federation (WIF) checks the `sub` claim of a GitHub Actions identity token against the rule before issuing a Claude API access token, and `sub` begins with `repo:<owner>/<repo>`. Set this in the rule's `match` block:

```json
{
  "subject_prefix": "repo:your-org/your-repo:*"
}
```

Other repositories in the organization no longer match. The wildcard does cover multiple event types from that one repository, since the end of `sub` varies among `ref:...`, `environment:...` and `pull_request`. Pair it with a `ref` constraint under `claims` to keep pull-request runs and feature branches out.